**`mail.port` values and STARTTLS on a self-hosted Managed Agents server**

`mail.port` tells a self-hosted Claude Managed Agents server which port to use on its mail server, and two errors can lead you to change it. With the value `465`, the log shows `mail.port: 465 is a port for TLS from the first byte`, and the fix is port `587`. The message `the server does not offer the upgrade` calls for a mail server or port that offers STARTTLS, the upgrade of a connection to TLS. Both are mail errors, so `check-mail` shows them too. Restart the server after either change.